**I want a Claude Managed Agents agent that writes the code itself and never farms work out, but can ask a stronger model for guidance. How do I set that up in Python?**

Enable `advisor` in the `multiagent` block and explicitly disable `subagents` and `workflows`. The explicit step matters because both are on by default in that block. This example uses the beta Python SDK call, with Claude Sonnet 5.6 doing the work and Claude Opus 5.6 as the advisor, the model it can consult mid-turn:

```python
agent = client.beta.agents.create(
    name="Backend engineer",
    model="claude-sonnet-5-6",
    system="You implement backend features end to end.",
    multiagent={
        "type": "multiagent_20261001",
        "advisor": {"type": "enabled", "model": "claude-opus-5-6"},
        "subagents": {"type": "disabled"},
        "workflows": {"type": "disabled"},
    },
)
```

The SDK sets the `managed-agents-2026-04-01` beta header automatically on this call.